An admin screen for a museum's audio-guide builder lists exhibit PDFs uploaded to Claude, with a column for when each stops being usable. Some were uploaded with a time limit and some without, and the C# developer needs to tell the two apart.

The Claude Files API reports this in `ExpiresAt`, a property of `FileMetadata`, the object that the Anthropic C# SDK returns from `client.Files.Upload`. It gives the expiry time of a file uploaded with `ExpiresInSeconds`, and it is `null` for a file with no expiry. With `temporary` as the upload result:

```csharp
Console.WriteLine($"{temporary.ID} {temporary.ExpiresAt}");
```

This behavior applies to `client.Files` with no beta header, which needs SDK 12.41.0 or later. Requests that still send the old `files-api-2025-04-14` beta header get the field back only when an expiry is set.